A C# developer who wants to send several Claude message requests as one batch, check on that batch and then read its output needs three calls in the Anthropic C# SDK. Submitting is done by `Create`, refreshing by `Retrieve`, and reading results by `ResultsStreaming`. All three belong to the Message Batches API and are found in the same place, under `Messages` on the `AnthropicClient`: `client.Messages.Batches`.

```csharp
batch = await client.Messages.Batches.Retrieve(batch.ID);
```